Dropping a plugin from a Claude Tag Bundle in Slack means reading the current list and sending all of it back without that ID; adding one means sending it back with an extra ID. In the Anthropic Python SDK:

```python
client = anthropic.Anthropic()
bundle_id = "capp_011CZkZjLP1cWxj5EtMmdgbq"

current = client.beta.organization.claude_tag.bundles.plugins.retrieve(bundle_id)

result = client.beta.organization.claude_tag.bundles.plugins.update(
    bundle_id,
    plugin_ids=[
        p for p in current.plugin_ids if p != "plugin_01Mr2wP7sU3aJ8vX5cY6nS9t"
    ],
)
```

Afterward, `result.plugin_ids` holds the updated list. Both directions use the same `update` method of the Claude Tag API, in beta for Claude Enterprise organizations.